# Specification: fields for a Claude API cost dashboard

Each field below exists because an Anthropic measurement would be misread without it. SWE-bench Pro figures refer to Anthropic's 478-problem subset of that coding benchmark.

**Field 1: tokens per task and price per token, shown separately.** Token counts alone would flag Claude Sonnet 5 as a regression, since it used more tokens per task than Claude Sonnet 4.6. Its lower per-token price more than made up the difference. Show the cache-read rate, the price of input served from the prompt cache, per model: it accounted for most of Claude Fable 5.1's saving.

**Field 2: solve rate beside cost per solved task.** At shipped defaults and priced as a customer is billed, Claude Opus 4.8 matched Claude Opus 4.7's solve rate for 14% less (one run each). Claude Opus 5 (two runs) cost 21% more than Opus 4.8 and solved 12 more points of tasks.

**Field 3: effort level.** This per-request setting trades cost for intelligence, and caching paid more as it rose. Uncached cost divided by metered cost was 2.4 at `low`, 3.8 at `high`, and 5.4 at `xhigh` (one run) for Claude Opus 5.5. For Claude Sonnet 5.5, with cache reads at $0.10 USD per million tokens, it was 2.4 at `medium` and 3.1 at `high`.

**Field 4: 90th-percentile and maximum cost per run.** Averages hide tails. On 10 selected BrowseComp browsing problems, a Claude Fable 5 orchestrator delegating to one Claude Sonnet 5 worker cost about half of Fable 5 alone on average. At the 90th percentile it cost about a third, $12 USD against $33 USD, with a band of about 20% on delegated figures. The maximums were $42 USD and $84 USD, and the $84 USD solo run was wrong.